**I can open `\\fileserver\team\report.html` in Explorer just fine. Why is Claude Code so fussy about publishing it as an artifact?**

Your access to the file isn't the issue. Merely looking up a path that names a network host contacts that host, and on Windows that contact can send the host your credentials. For that reason, Claude Code declines to publish an artifact from such a path and doesn't read the file either.

On Windows, this covers `\\server\share` paths, except those under a mapped network drive passed with `--add-dir` at launch. On macOS and Linux, it covers automount paths like `/net/<host>/page.html`. The refusal in the Artifact tool result begins `Not published: that file is on a network share`.